A nonprofit's data analyst is building a dashboard comparing how many people signed up for the annual summit on Zoom Events with how many turned up, both overall and talk by talk. She also wants sign-ups for the on-demand videos.

Four report endpoints supply this, and each has its own read scope, meaning a per-endpoint permission. The granular OAuth scopes reference in the Zoom plugin of Anthropic's knowledge-work-plugins repository maps the Zoom Events reports this way:

- Event attendance (Live or Lobby) report: `zoom_events:read:event_attendance`
- Session attendance report: `zoom_events:read:session_attendance`
- Event registrations report: `zoom_events:read:event_registration`
- VOD (video on-demand) channel registration report: `zoom_events:read:vod_registrations`

All four are also available with `:admin` appended, as in `zoom_events:read:event_attendance:admin`. The spelling differs between two of them: `event_registration` is singular, while `vod_registrations` is plural.